Some of the Vermont Medicaid files download cleanly for a health-policy graduate student, while others fail with a 403 error, and he suspects a bug in his script. The explanation appears in `STATES.md`, the state Medicaid policy scrape checklist in the fraud-detection skill of Anthropic's anthropics/healthcare repository. Vermont's DVHA index links to about 25 supplement PDFs that are split across two hosts.

Files on vtmedicaid.com return 200 to curl. Files on dvha.vermont.gov return a 403 from Incapsula, so those need a browser. The student can script the first host and open the second in a browser, starting from https://dvha.vermont.gov/providers/manuals.

The Vermont row also lists what he should stop hunting for. The state has no standalone Physician manual and no standalone Lab manual, and its waivers for home and community-based services (HCBS) fall under DAIL.